A news aggregator tags headlines from several small services, each written in a different year. The developer wants them all on Claude Haiku 5.5 and needs to know which model strings to search for in the configuration files.

Code written for Claude Haiku 3.5 or Claude Haiku 3 can hold any of three values: `claude-3-5-haiku-20241022`, its alias `claude-3-5-haiku-latest`, or `claude-3-haiku-20240307`. Each one becomes `claude-haiku-5-5`. A service on Claude Models on Google Cloud (Google managed) uses the form `claude-3-5-haiku@20241022`, which is also replaced with `claude-haiku-5-5`. Amazon Bedrock services take the Claude Haiku 5.5 ID for that platform.

A Messages API request body after the change looks like this:

```json
{
  "model": "claude-haiku-5-5",
  "max_tokens": 16000,
  "messages": [{ "role": "user", "content": "Tag this headline: ..." }]
}
```

The ID swap is only one step of the migration from these retired models.